`"status": "running"` on a `tool_result` block makes a tool call async on the Claude Messages API. The application starts the slow work in the background and answers the call immediately with this block, and the outcome follows later. Quick tools don't use it: run them directly and return a final result as usual. In this Python example, `run_tests` is your slow function and `tool_use_id` is the call's ID:

```python
from concurrent import futures

executor = futures.ThreadPoolExecutor()
running = {}

running[tool_use_id] = executor.submit(run_tests, "api")
result = {"type": "tool_result", "tool_use_id": tool_use_id,
          "content": "Started the tests of api. They are still running.",
          "status": "running"}
```